The `ant` command that lists running sessions is your progress check when you drain self-hosted Claude Managed Agents for an upgrade, on Kubernetes or on Docker Compose:

```bash
ant beta:sessions list --status running
```

Stop your clients from sending messages before you start checking. Run the command in a second terminal, one that points to your own server, and repeat it until no session is running. For a session that doesn't finish, interrupt the agent.